**Taking away write and read-only access in a single request**

If someone used claude.ai to grant `acme/payments` both write and read-only access in a Claude Tag Bundle, dropping it from the write access list alone leaves the read-only grant, which then shows in the read-only list. Omit the repository from both lists at once, keeping the entries that should stay:

```json
{
  "repositories": ["acme/api"],
  "read_only_repositories": ["acme/docs"]
}
```

The request that takes this body is Update Bundle Repositories, part of the beta Claude Tag API for Claude Enterprise organizations only.